`MaxTokens` is the property on a Messages API request in the Anthropic C# SDK that has to be raised for very long output. Setting it to `128000` on a `client.Messages` request allows output of 128k tokens, and such a request is sent over the streaming path.

```csharp
MaxTokens = 128000,
```

Claude 4+ models support 128k output natively. A request to one of them needs no `output-128k-*` beta header, and it stays on the non-beta `client.Messages` path instead of moving to the beta namespace.